# How to set up `runc` during a first install of self-hosted Claude Managed Agents

This procedure is for a new Kubernetes install whose nodes can run neither gVisor nor Kata, so agent sandboxes will run under `runc`, the standard container runtime. If your organization lacks access to self-hosted Claude Managed Agents, ask your Anthropic account team for it first.

**Check the cluster.** It has to be outside Google Kubernetes Engine (GKE) and meet the requirements for other clusters, the sandboxed runtime excepted.

**Pause the install at the right moment.** Follow the stack installation until you have saved `cma-values.yaml`, the sandbox values file, and confirm that its `platform` is `eks`, `aks` or `generic`. Do not run the last `helm install` yet.

**Reserve nodes.** Put the label `cma.anthropic.com/sandbox-node=true` and the taint `cma.anthropic.com/sandbox-node=true:NoSchedule` on every sandbox node, and run no other workloads there.

**Define the RuntimeClass.** Save this as `runc.yaml`:

```yaml
apiVersion: node.k8s.io/v1
kind: RuntimeClass
metadata:
  name: runc
handler: runc
scheduling:
  nodeSelector:
    cma.anthropic.com/sandbox-node: "true"
  tolerations:
    - key: cma.anthropic.com/sandbox-node
      operator: Equal
      value: "true"
      effect: NoSchedule
```

```bash
kubectl apply -f runc.yaml
```

**Point the chart at the class.** Add the following to `cma-values.yaml`. The `create: false` line matters on Amazon EKS, where it prevents the chart from making its own class.

```yaml
runtimeClass:
  name: runc
  create: false
```

**Install the sandbox chart.** Change to the top directory of the archive for your server's release and run the command below. An existing install uses the same command with `upgrade` in place of `install`.

```bash
helm install cma kubernetes/chart --namespace cma -f cma-values.yaml --wait
```